`resources:` and `resources.add` are the Ruby SDK's two routes for attaching an uploaded file to a Claude Managed Agents session (beta). The first is an array argument of `client.beta.sessions.create` and applies while the session is being created. The second, `client.beta.sessions.resources.add`, takes the ID of a session that is already open and attaches an additional file to it.

```ruby
# At creation
session = client.beta.sessions.create(
  agent: agent.id,
  environment_id: environment.id,
  resources: [{type: "file", file_id: file.id, mount_path: "/data.csv"}]
)

# Later, on the open session
client.beta.sessions.resources.add(session.id, type: "file", file_id: other_file.id)
```